A clear problem and a few focused sessions with a coding agent are now enough to produce a working prototype, and a co-founder who knows the right stack has stopped being a requirement. Validation has shortened as well, from cycles measured in months to cycles measured in afternoons. Both statements are Anthropic's claims, made in The Founder's Playbook, its guide to building an AI-native startup.